**My code or my config? I want the Anthropic SDK out of the picture while debugging AWS federation.**

Two shell commands exercise Workload Identity Federation for the Claude API without the SDK. Run them from inside the workload, because STS uses the workload's ambient AWS credentials. The AWS CLI prints a JWT, and `curl` posts it to the token endpoint:

```bash
JWT=$(aws sts get-web-identity-token \
  --region us-east-1 \
  --audience "https://api.anthropic.com" \
  --signing-algorithm RS256 \
  --duration-seconds 300 \
  --query WebIdentityToken --output text)

curl -sS https://api.anthropic.com/v1/oauth/token \
  -H "content-type: application/json" \
  -d @- <<JSON
{
  "grant_type": "urn:ietf:params:oauth:grant-type:jwt-bearer",
  "assertion": "$JWT",
  "federation_rule_id": "fdrl_...",
  "organization_id": "00000000-0000-0000-0000-000000000000",
  "service_account_id": "svac_...",
  "workspace_id": "wrkspc_..."
}
JSON
```

Fill in your own IDs first. An `access_token` that starts with `sk-ant-oat01-` means the exchange succeeded with those IDs. A `401` with `Authentication failed` carries no explanation, and the deny reason is on the Claude Console's authentication history page.